**When paging through batches asynchronously with the Anthropic Java SDK, how do I learn that it finished or failed?**

There are two ways. Give `subscribe` an `AsyncStreamResponse.Handler<>` that overrides `onNext` for each item and `onComplete` for the end, where a present `error` signals failure. Or chain `onCompleteFuture()` and `whenComplete`, where `error` is non-null on failure. The output calls below use JDK 25's `IO.println`.

```java
CompletableFuture<BatchListPageAsync> pageFuture = client.async().messages().batches().list();

pageFuture.thenAccept(page -> page.autoPager().subscribe(new AsyncStreamResponse.Handler<>() {
    @Override
    public void onNext(MessageBatch batch) {
        IO.println(batch);
    }

    @Override
    public void onComplete(Optional<Throwable> error) {
        if (error.isPresent()) {
            throw new RuntimeException(error.get());
        }
    }
}));

// Or use futures
pageFuture.thenAccept(page -> page.autoPager()
    .subscribe(batch -> {
        IO.println(batch);
    })
    .onCompleteFuture()
    .whenComplete((unused, error) -> {
        if (error != null) {
            throw new RuntimeException(error);
        }
    }));
```